**What can the MCP Apps leads decide by themselves? Could they close a SEP without explanation, or pick who becomes a member?**

The WG Leads of the MCP Apps Working Group, which maintains the official Model Context Protocol extension for interactive user interfaces, act autonomously in three areas. These are meeting logistics and scheduling, prioritization of proposals within the group, and triage and closure of in-scope SEPs (the proposals through which MCP changes are put forward). They can close an in-scope SEP on their own authority, but not silently, because triage and closure come with a documented rationale. Membership follows a different rule: the authority for approving a new WG Member lies with WG Member sponsors.